**The host is on the allowlist, but Claude still can't reach it**

*I'm new to managing Claude Desktop on third-party (3P). I added a site to `allowedEgressHosts`, double-checked the spelling, and fetches still fail. Doesn't that setting guarantee access?*

It doesn't guarantee access. `allowedEgressHosts` is Claude Desktop's agent egress allowlist, which the app checks before Web Fetch in the Claude tab sends a request. Your organization's perimeter firewall is a separate, outer layer. A host that the key allows still won't be reachable if your corporate network blocks it. Check whether the firewall permits that host, since both layers have to let the request through.